**My understanding is that Anthropic's Enterprise AI Transformation Guide helps with making the internal business case, not only with the rollout steps. Have I got that right?**

That's right. The guide walks through how to implement Anthropic's three steps, which are laying the foundation, launching a pilot and scaling impact, and it takes on three further tasks along the way. One is building effective business cases that secure cross-functional support, which is the part you're asking about. Another is identifying high-impact use cases specific to your organization's industry. The last is driving AI upskilling and adoption across the organization.